Elif runs a small online shop and does her own coding. She has just pushed a change and would normally stick a note on her monitor to look at the deploy tomorrow afternoon. She is in the middle of a local Claude Code Desktop session and doesn't want to fill in a form.

She can create a scheduled task simply by describing it in any local Desktop session. Typing "remind me at 3pm tomorrow to check the deploy" creates a one-time task that disables itself after it fires, so it won't repeat the next day.

The same method handles repeating work: "set up a daily code review that runs every morning at 9am" creates a recurring task. Local scheduled tasks require Claude Desktop 1.1.5368 or later, and they fire only while the app is open and the computer is awake.